Anthropic's Cost Optimization page quantifies the measured expectations used to size Claude API cost levers. Each lever's savings ceiling, the most it could save, combines those expectations with the application's own spend components, whether measured or estimated. Any per-model figure should come from a fetched copy of the page. If the fetch failed, the ceiling is carried as a relative bucket, such as largest, medium or small.